**How to take an app from description to launch with the Floot plugin**

Floot is a Claude marketplace plugin for making websites and mobile apps and hosting them, using a Claude subscription that you already hold. The steps below follow the workflow in Floot's marketplace listing and name the plugin's tools for each area of work.

**Step 1: Describe the app.** Tell Claude what you want built. According to Floot, your description is the starting point.

**Step 2: Let Claude write the code.** Claude writes it in a Floot project. The plugin's tools for projects, files and code include `create_project`, `list_projects`, `list_files`, `edit_file`, `copy_file`, `delete_file`, `apply_patch` and `add_dependency`.

**Step 3: Watch the preview.** Floot's listing says that a live preview updates while Claude works, so you can see the app as it changes. Two of the plugin's tools carry the preview in their names: `get_preview_url` and `navigate_preview`. Among the status tools are `get_job_status`, `get_logs` and `cancel_request`.

**Step 4: Publish when it looks right.** The timing is your decision. In Floot's words, "you publish when it looks right." The tools named for publishing are `publish_app` and `get_publish_status`.

**The result.** According to the listing, Claude puts the app online as a web app, and that web app has its own address.